`supported` is the flag that ends each capability path in the Claude Models API, and it carries the yes-or-no answer for a feature. The paths begin at a model's `capabilities`, a nested structure whose entries include `image_input`, `structured_outputs`, `thinking`, `effort` and `context_management`. Some paths are short and others run deeper, as these Anthropic Python SDK reads on a model object `m` show:

```python
if caps := m.capabilities:   # may be None
    caps.context_management.supported
    caps.effort.max.supported
    caps.thinking.types.adaptive.supported
```